# Troubleshooting: a plugin eval case has no `W/OUT` score or `Δ`

**Applies to:** `claude plugin eval` in Claude Code v2.1.269 or later.

**What normally happens.** With a plugin under test, a case runs in two arms. The with-arm is the set of runs that load the plugin, and the without-arm repeats the same number of runs with no plugin. Both scores appear in the summary and the report, along with `Δ`, the with-arm score minus the without-arm score.

**Symptom.** One or more cases show no `W/OUT` value and no `Δ`, which means only the with-arm ran. There are three causes to check.

1. **The command included `--ablation none`.** This flag puts every case on a single arm. It halves the cost and is useful while you iterate on graders, but it removes the comparison. Drop the flag to get `Δ` back. The absolute score may also move, since `--ablation none` excludes no graders from scoring while two-arm mode excludes some.

2. **The case resumes a transcript and the target is a path.** If you pointed the command at a path such as `.` instead of an installed plugin's name, a case that sets `context.history_file` defaults to one arm. Claude Code assumes that the recorded conversation already reflects the plugin. Look on stderr for a `single-arm (no Δ)` notice, which names the affected cases. To compare the resumed turn with and without the plugin, ask for both arms:

   ```bash
   claude plugin eval . --ablation with-without
   ```

3. **Claude Code couldn't locate the case's plugin.** With a path target, a case whose plugin wasn't found also falls back to one arm by default.